# Code review: retiring one region's bucket

A Google Cloud project used with Claude on Google Cloud's Agent Platform has buckets for `us` and `eu`, and a pull request is meant to drop only the `eu` bucket. It calls the Claude API beta endpoint Update Google-Managed Project Data Controls with this path and body:

```
POST /v1/organizations/providers/google/projects/my-project-id/data_controls

{"storage": {"type": "disabled"}}
```

**Comment 1, the path.** `my-project-id` is a project ID. The `project_number` path parameter needs the project's number as a string, for example `123456789012`.

**Comment 2, the scope of `disabled`.** `storage` is the customer-owned storage control. Sending it with `type: "disabled"` turns the whole control off and removes every region's bucket, including `us`. The `cmek` parameter, which is the customer-managed encryption key control, behaves the same way: `type: "disabled"` turns it off and removes every region's key.

**Comment 3, the narrower change.** With `type: "enabled"`, the `buckets` map edits regions one at a time. A `null` value removes that region's bucket, an object with `project_number` and `bucket_name` sets it, and an unlisted region keeps its bucket.

```
POST /v1/organizations/providers/google/projects/123456789012/data_controls

{"storage": {"type": "enabled", "buckets": {"eu": null}}}
```

This version leaves `us` in place, which satisfies the rule that at least one region has a bucket while the control is on.

**Comment 4, a rejected alternative.** Pointing `eu` at the `us` bucket is not an option, because a bucket can serve only one region.

**Comment 5, no change needed.** Leaving `cmek` out of the body is correct. Both `cmek` and `storage` are optional, a request sends either one or both, and the omitted control stays as it is.